Security of user data came first on the evaluation list because domestic workers, the intended users, include vulnerable communities. Privacy went on to decide which model was selected, although the initial contact had a different cause: Alistair Stephenson described Anthropic's public emphasis on safety as "our entryway into the conversation." This is how the National Domestic Workers Alliance, where Stephenson is Chief Strategy and Impact Officer, came to build Ask Aya on Claude.